The hybrid approach in the Zoom Meeting SDK for Windows combines SDK rendering and raw-frame access in one application. The Zoom plugin's Meeting SDK (Windows) skill gives the steps: initialize with `ENABLE_CUSTOMIZED_UI_FLAG`, create an `ICustomizedVideoContainer` for the main view, and also call `createRenderer()` and `subscribe()` to get raw data on specific users. Both parts can run simultaneously.

```
ENABLE_CUSTOMIZED_UI_FLAG
ICustomizedUIMgr::CreateVideoContainer()
createRenderer()
IZoomSDKRenderer::subscribe(userId)
```